Both `pause_turn` and `tool_use` can be the `stop_reason` on a Claude API response that ends with an unrun `server_tool_use` block, which is a call to a tool that Anthropic executes. They resume differently. A `pause_turn` response has no client `tool_use` block (a call your code must run) waiting, so you re-send the assistant content as-is. A `tool_use` response goes back together with a new user message that holds your client `tool_result` blocks. If the request enables Resumable Messages (beta), continue a `pause_turn` response with its resumption token.